**Timeline of a Zoom user OAuth session**

The OAuth runbook in the partner-built Zoom plugin for Claude gives advice for each stage in the life of a token. Arranged in order for a user OAuth flow, where an app acts on behalf of users, the stages look like this.

**Before authorization.** The app generates a `state` value. The runbook says to do this in every user OAuth flow and to let the value expire quickly.

**At the redirect callback.** A healthy callback receives a `code` and a valid `state`, which is one of the runbook's three quick probes. The app verifies the `state` and consumes it once. If a `code` is present but the `state` is missing or invalid, the app rejects the callback and restarts auth.

**At the token response.** Another probe is that the token endpoint returns JSON with `access_token`.

**On the first API call.** The third probe is a request to `/v2/users/me` that succeeds with the bearer token:

```bash
curl -X GET "https://api.zoom.us/v2/users/me" \
  -H "Authorization: Bearer $ZOOM_ACCESS_TOKEN"
```

**After about 1 hour.** According to the runbook, this is when a Zoom access token expires.

**At each refresh.** Refresh tokens are to be treated as rotating credentials. The app persists the new refresh token that the refresh response returns, every time.

**Later, if that step was skipped.** Stale refresh tokens cause intermittent auth failures, the runbook warns.

**When a refresh fails.** The app should fall back to re-authorization.